A freelance translator named Henrik is considering an add-on that lets Claude phone him. He has read that parts of it run at particular moments in a session, and he wants to know which moments.

The add-on is /call Me, a Claude marketplace plugin that calls or texts the user's iPhone or Android phone and needs the /call-me app. It includes four hooks, meaning pieces that run when a particular event occurs:

- SessionStart runs when a session starts.
- UserPromptSubmit runs when a prompt is submitted.
- Stop runs when Claude finishes responding.
- SessionEnd runs when a session ends.

Henrik can match these to his working day. Opening a session triggers SessionStart, and sending a passage to translate triggers UserPromptSubmit. When Claude completes its reply, Stop runs. SessionEnd runs once the session is over.